*Writing a unit-style check in Java against a Claude API message: was `id` left out, sent as null, or sent as a real string? Three cases. How?*

Get the raw value through `_id()`, which returns the Anthropic Java SDK's `com.anthropic.core.JsonField`, and test it in order:

```java
import com.anthropic.core.JsonField;
import java.util.Optional;

JsonField<String> id = client.messages().create(params)._id();

if (id.isMissing()) {
    // not present in the JSON response
} else if (id.isNull()) {
    // present, set to literal null
} else {
    Optional<String> text = id.asString();
}
```

`isMissing()` means the property is absent from the JSON, whereas `isNull()` means it was set to literal null. In the last branch, the `Optional<String>` from `asString()` tells you whether the value was provided as a string. Other methods include `asNumber()` and `asBoolean()`.